A public link to a Claude chat (Free, Pro, Max, and Ultra plans) gives view-only access to a snapshot, yet anyone who can view the page can copy, screenshot, or repost what's in it. Third-party archive and scraping services may also save their own copy. The shared page carries a "noindex" instruction asking search engines not to list it, but that instruction doesn't govern those third-party copies.